Take a person who is in two organizations: one is a Claude Platform organization, and the other has nothing but a Claude subscription. For Linked billing approval (beta, Claude API), the subscription-only organization doesn't count, which leaves a single Claude Platform organization. With just one, the approval page doesn't ask the person to choose, and it leaves out the **Select an organization** screen.